On a factory floor, a maintenance-log summarizer runs in an OpenShift cluster that accepts no inbound traffic from the internet. Its developer wonders how Anthropic could check that tokens from these pods are authentic when it can't see the cluster.

Workload Identity Federation (WIF) on Claude Platform validates token signatures against the issuer's JWKS, the set of keys used to verify the tokens that the cluster signs. One of two conditions must hold. Either the issuer's JWKS endpoint is reachable from the public internet over HTTPS on port 443, or the JWKS is fetched from inside the cluster and registered in `inline` mode.

The factory cluster fails the first condition, so the second applies. The developer runs `kubectl get --raw /openid/v1/jwks` from inside the cluster, then chooses the **inline** JWKS source for the federation issuer and pastes the keys.